**What's the message order for re-adding an instruction right after compacting a Claude conversation?**

Place it in a `role: "system"` message directly after the new `user` message. With Claude API compaction (beta header `compact-2026-09-04`), the `messages` of your next request go like this:

1. The compaction block.
2. Any kept turns, meaning the turns that follow the block.
3. The new `user` message.
4. The `role: "system"` message with what you're restating.

This order serves for an instruction, an effort level or a tool change. On the requests after that, don't move or edit those entries, and add new turns after the system message. Placing it last matters on models with preserved thinking, like claude-opus-5-6, where a system message before or between kept turns invalidates the kept thinking after it.